**Q: Which `model` is which? The advisor tool JSON I inherited has that key twice.**

Each one names a different role. In a Messages API request, the top-level `model` is the executor, which carries out the task. The `model` inside the advisor tool definition is the advisor, which the executor consults mid-generation for guidance. This JSON fragment runs Claude Sonnet 5.6 as executor and Claude Opus 5.5 as advisor:

```json
{
  "model": "claude-sonnet-5-6",
  "tools": [
    {
      "type": "advisor_20260301",
      "name": "advisor",
      "model": "claude-opus-5-5"
    }
  ]
}
```

The two values have to be a supported pairing. When they aren't, the Claude API rejects the request with a `400 invalid_request_error` that names the pair, so editing either field can break a working request. The advisor tool is in beta and uses the `advisor-tool-2026-03-01` header.